**Q: We're about to ship a Zoom backend on Rivet that handles webhooks and makes API calls. I've done plenty of Node integrations, so what tends to go wrong with this setup specifically?**

The "Rivet Event-Driven API Orchestrator" guide in the partner-built Zoom plugin for Claude names four key risks for this kind of backend:

- **Port mapping:** the per-module endpoint port mapping can be incorrect.
- **OAuth:** the redirect or the state can be mismatched.
- **Scopes:** there can be a scope mismatch for the endpoint calls you make.
- **Payloads:** event payloads can drift across versions.

The port risk is stated per module, and this pattern can involve one or more Rivet module clients in the same service. The scope risk concerns outbound endpoint calls, while payload drift concerns the events that your handlers receive.